HubSpot, Mixpanel, Zoom, Linear, Clay, and n8n are six tools that one company's revenue team has made reachable from Claude Code. The link in each case is an MCP server, a connector that uses the Model Context Protocol. This setup is described in Anthropic's customer case study about OpusClip and the go-to-market workflows its B2B revenue team built.